Three staff members at a regional museum publish articles whenever they find time, so some months are crowded, others are empty, and nobody knows who approves what. Their manager, Ingrid, wants a publishing plan that the team can keep up.

For that purpose, the Content Writer Skills - Automations.app plugin offers `content-editorial-calendar`. The plugin's listing in the Claude marketplace says that this skill builds a useful, sustainable editorial calendar, meaning a schedule of planned content. The calendar includes content roles, audience needs, dependencies, review owners and measurement checkpoints. Review owners speak to Ingrid's approval problem, dependencies capture what a piece relies on, and measurement checkpoints set moments for looking at results. The skill is one of 16 in the plugin, which she adds through the "Add to Claude" link on its listing.